An e-commerce catalog tool watches a single feed while an agent enriches thousands of product listings. The developer sees workers start and stop but never sees what they say, and suspects dropped events.

Nothing is being dropped. In Claude Managed Agents (beta), the job is a workflow run, a program written by the agent whose agents each work in a session thread. Four events from a run's thread also arrive on the session's primary stream:

- `session.thread_created`
- `session.thread_status_running`
- `session.thread_status_idle`
- `session.thread_status_terminated`

A thread's message events stay on its own stream, so reading a worker's messages means streaming that thread. If the tool relies on webhooks, the server sends thread webhooks for a run's threads as it does for any child thread.